Site reliability engineer Chloe watches every production service from one set of Grafana boards. The exception is a support agent built on the OpenAI Agents SDK, which she inspects in that SDK's built-in tracing dashboard. The team is porting the agent to Claude, and she asks what she will look at afterwards.

The Claude Agent SDK is OpenTelemetry-native (OTel for short), and this takes the place of the built-in tracing dashboard. Its OpenTelemetry export plugs into an existing observability stack such as Grafana, Datadog or Honeycomb. Chloe's task in the migration is to wire that export to the stack she already runs, so that the agent's telemetry appears in Grafana with her other services. A team that uses Datadog or Honeycomb wires the same export to its own stack.